**`Create*`, `Update*` and `Delete*` denies leave telemetry destination gaps**

The wildcards `aws-external-anthropic:Create*`, `Update*` and `Delete*`, used in an IAM deny on Claude Platform on AWS, still let a principal add workspaces to a telemetry destination and remove them. Closing every write route under `/v1/organizations/telemetry_destinations` takes a deny on six actions:

- `CreateAccountTelemetryDestination`
- `UpdateAccountTelemetryDestination`
- `DeleteAccountTelemetryDestination`
- `TestAccountTelemetryDestination`
- `AddTelemetryDestinationWorkspace`
- `RemoveTelemetryDestinationWorkspace`